**How the client-side refusal fallback middleware handles a streamed refusal**

The Claude SDKs for Python, TypeScript, C#, Go, Java, PHP, and Ruby include a beta middleware that retries a refused request on fallback models that you list. A refusal is a response with `stop_reason: "refusal"`. The middleware handles Create a Message calls made through the beta namespace, and streaming calls get special treatment, because your code may already be reading events when the refusal arrives.

Instead of giving you a second stream, the middleware feeds the fallback model's events into the one that you have open. Your consumer sees a single `message_start`. Each handover from one model to the next is marked by a `fallback` block, and the final `message_delta` carries `usage.iterations`.

Some text may have streamed before the refusal. When the refusal allows it, the fallback model picks up that partial output and continues it. The Claude API can reject this continuation form, and in that case the middleware sends the retry one more time without it.

Whether a retry happens depends in part on the credit token, which a refusal can carry only when the request was sent with a credit beta. The middleware adds `fallback-credit-2026-07-01` by default. All seven SDKs retry a streamed refusal that has a token. None of them retries a tokenless refusal that comes partway through the output. That refusal reaches your code.

Failures along the list don't end the stream early. A fallback request that fails is skipped, and the token is handed to the next entry. Should every entry fail, the caller receives the refusal.